The Enterprise Admin Console, in beta at the time, became a place to manage the Claude add-ins for Microsoft 365 for a specific group of customers, as Anthropic announced on December 16, 2026. That group consists of customers who run Claude through Amazon Bedrock, Google Cloud Vertex AI, Microsoft Foundry, or their own gateway.